How much polling a dispatch dashboard can do

A freight company shows its dispatchers a live board of agents that are rescheduling deliveries. The board refreshes by fetching each session repeatedly, and it opens a live event feed whenever someone clicks a row. The developer needs a ceiling for that traffic before adding more screens.

In Claude Managed Agents, a beta feature that uses the `managed-agents-2026-04-01` header, this traffic goes to read endpoints. Retrieve, list, and stream are all read operations, and read endpoints are limited to 1,200 requests per minute for each organization. Stream requests therefore belong in the tally next to the fetches.

For example, retrieving 100 sessions every 5 seconds is 1,200 requests per minute, which leaves nothing for lists or streams. A longer refresh interval restores headroom. Creating sessions falls under a separate limit of 300 requests per minute.